`stop_details.explanation` is a string-or-null field in Claude Messages API responses that holds a human-readable explanation of a refusal. Its text is not guaranteed to be stable. The value is `null` when no explanation is available for the category, meaning the policy category reported beside it in `stop_details.category`.

```json
{
  "type": "refusal",
  "category": "general_harms",
  "explanation": null
}
```